The `anthropic-beta` header, the `thinking.block_binding` field, and `cache_control` are what to review on a proxy that handles model calls when self-hosted Claude Managed Agents is upgraded from 0.16.0 or earlier. A proxy that filters Claude API requests has to allow the header and the field; where that isn't possible, turn off earlier thinking. A proxy that adds `cache_control` to model calls needs that behavior switched off. Otherwise, model calls from the new release can fail.